A freelance game developer named Ingrid keeps a desktop tower switched on around the clock in her studio. She wants Claude Code to run on that tower while she steers it from a tablet elsewhere, and she wonders whether she has to set up server infrastructure for it.

Remote Control is the Claude Code feature for this: it lets her run Claude Code on her own always-on machine and drive it from other devices. It is also available on Pro, Max, and Ultra plans.

Self-hosted environments solve a different problem. They are a public beta for Team and Enterprise organizations that moves cloud sessions, the sessions that run somewhere other than a developer's machine, onto infrastructure the organization operates. A team that runs Claude Code only on developers' own machines has nothing to configure for self-hosted environments.